**Which ad platforms each Opus Growth feature names**

The Opus Growth plugin, listed in the Claude marketplace, lets a user manage nine ad platforms by chatting with AI, but its listing names a different set of platforms for each feature. Comparing the sets shows what is promised where.

- **Management by chat** names all nine: Google Ads, Meta Ads, Microsoft Advertising, TikTok Ads, LinkedIn Ads, ChatGPT Ads, Apple Ads, Snapchat Ads and Reddit Ads.
- **Side-by-side accounts** names six: Google Ads, Meta Ads, TikTok Ads, LinkedIn Ads, Microsoft Advertising and ChatGPT Ads. These accounts are compared over the same dates and on the same metric.
- **Starting paused** applies to new campaigns on four: Google Ads, Meta Ads, Microsoft Advertising and ChatGPT Ads.
- **Starting as a draft** applies to new campaigns on one, LinkedIn Ads.
- **Search terms that waste money** are named for two: Google Ads and Microsoft Advertising. The plugin identifies the search terms and the campaigns that spend without producing sales, then prepares a preview of pausing them.

Google Ads and Microsoft Advertising appear under management, comparison, the paused start and the search-term check. LinkedIn Ads differs from them in starting as a draft. Apple Ads, Snapchat Ads and Reddit Ads appear among the nine managed platforms but not among the six that the listing names for side-by-side comparison.